**Two consoles with similar names**

An engineer building a freight-quoting tool has used platform.claude.com for months. His team has now stood up self-hosted Claude Managed Agents, and he opens the new server's address in a browser, expecting to land in the familiar website. He wonders whether the page is just another door to the same place.

It is a separate thing. The webpage that a self-hosted Claude Managed Agents server serves at its API address is called the console, but it isn't the Claude Console at platform.claude.com. The server's console displays only what is on that server. For the freight team, that makes it the place to look at the agents, sessions, environments, credential vaults, memory stores, and skills held on their own server. Anything that isn't on the server won't show up in it.